Seeing "No shared content found." in Claude's privacy settings means the account has no shared chat snapshots. When snapshots do exist, the same window shows a row for each one giving the chat's title, its share date, and the link. That window is the Shared chats modal, which opens under Settings > Privacy from the "Manage" button in the Your data section.